**Could you give me a real example of someone at Asana working with an agent on a shared task?**

Anthropic's September 29, 2026 article on Asana offers one involving Arnab Bose, the company's Chief Product Officer. Asana's communications team asked him to review a briefing document for a speaking engagement. Bose @-mentioned an AI agent on the task and asked it to also factor in his talk track from an earlier talk. The message was short because he had used that agent many times and the material was already in the Work Graph, Asana's model of related tasks, projects, goals, and conversations. A communications colleague could see both the request and the agent's response, and could go back and forth with the agent at the same time.